Lexology and JD Supra are the two aggregators of law firm alerts in the reg-feed-watcher source catalog, which belongs to the regulatory-legal plugin of Anthropic's claude-for-legal repository. Lexology (`https://www.lexology.com/account/rss`), owned by LBR, requires a free account and lets users build RSS feeds by topic and jurisdiction. JD Supra (`https://www.jdsupra.com/legal-news/rss-law-feeds.aspx`) needs no authentication and publishes multiple feeds by topic, but the catalog describes it as "Broader and noisier than Lexology." Content from either counts as a lead to trace back to the regulator.